The legacy Claude Enterprise token usage report, `GET /v1/organizations/analytics/usage_report`, reaches back only so far. A range cannot begin before 2026-01-01T00:00:00Z, and a first-page request cannot begin on a UTC day more than 456 days before the current UTC day. The beginning of the range is included in the results and is written as an RFC 3339 date-time with a timezone. Every request has to supply it, in the `starting_at` query parameter.

```http
GET /v1/organizations/analytics/usage_report?starting_at=2026-06-15T00:00:00Z&bucket_width=1h
```